During a cleanup week at a furniture retailer, a backend developer named Kofi finds old attributes that his team once defined for its feature switches. Before removing any, he wants an AI agent to help him see which exist and where they are used.

The team's flags live in CloudBees Unify, a DevSecOps platform. The CloudBees Unify MCP Server, the Claude marketplace connector that gives agents direct access to it, lists five tools for flag custom properties:

```
flag_custom_properties_add
flag_custom_properties_delete
flag_custom_properties_list
flag_custom_properties_flag_usage_per_environment
flag_custom_properties_target_group_usage
```

Three of them are named for basic operations: add, delete and list. The two longer names concern usage, one for flag usage per environment and the other for target group usage. Kofi would start with `flag_custom_properties_list`, check both usage tools, and turn to `flag_custom_properties_delete` last.